**Can I see which Office app a skill was used in?**

*Our finance team runs a skill in spreadsheets and sales runs the same one in slide decks. Does the analytics API lump all of that together as "Office"?*

No, you get it per app. Get Skill Usage (`GET /v1/organizations/analytics/skills`) puts an `office_metrics` object on each skill row. It reports Office Agent activity for that one skill on the given day, broken out into four Office products: `excel`, `outlook`, `powerpoint` and `word`. Your spreadsheet usage shows up under `excel` and the slide decks under `powerpoint`. The endpoint is available to organizations on a Claude Enterprise plan and requires an API key with the `read:analytics` scope.

```bash
curl https://api.anthropic.com/v1/organizations/analytics/skills \
    -H 'anthropic-version: 2026-10-21' \
    -H "Authorization: Bearer $ANTHROPIC_API_KEY"
```